To skip ahead faster, a developer of a courier company's badge-printing tool tried trimming the `page_` prefix from a token and then tried numbers such as `page=2`. The goal was simply to read all members of a Claude Enterprise organization.

Directory endpoints in the Compliance API, including List organizations and List organization users, expect the token exactly as issued. Check `has_more` in each response. While it is `true`, send `next_page` unchanged as the `page` query parameter:

```bash
curl --fail-with-body -sS -G \
  "https://api.anthropic.com/v1/compliance/organizations/91012d09-e48b-438e-a489-1bebfd8fa6f9/users" \
  -H "x-api-key: $ANTHROPIC_COMPLIANCE_ACCESS_KEY" \
  -H "anthropic-version: 2026-10-21" \
  --data-urlencode "page=page_8aW5kZXgicG9zaXRpb25fdG9rZW5fOTE0"
```

The loop ends at the final page, which shows `"has_more": false` and `"next_page": null`. The `before_id` and `after_id` cursors belong to the Activity Feed, a different scheme that the directory endpoints do not use.